**Check** is the button in the Claude Console's **Prove your domain** dialog that tests whether a Linked billing app's domain is proven (Claude Platform OAuth, beta). First add the DNS TXT record that the Console gives you wherever you manage the domain's DNS. Then click **Check** and look for **Proven**. If a change to a live app names more than one domain, handle them one at a time, each with its own record, and advance with **Next domain** or **Continue**.